**2-Step Verification and the Email Agent Demo**

"2-Step Verification" is the option on the Google Account Security page (myaccount.google.com/security) that enables 2-Factor Authentication for a Google account. It matters for Anthropic's Email Agent Demo, the local-only sample email client powered by Claude and the Claude Code SDK, because Gmail requires an App Password for the demo's IMAP connection. App passwords require 2-Factor Authentication, so this setup comes before one can be generated.